**Q: I just became the Claude admin at my company, and so far I've only worked out how to restrict MCP servers in Claude Code. Where do I learn about the rest, like company login, provisioning accounts and deciding who gets a seat?**

Read the Claude Enterprise Administrator Guide at https://claude.com/resources/tutorials/claude-enterprise-administrator-guide. It covers four topics: SSO (single sign-on, the company login you're asking about), SCIM (the standard for provisioning user accounts), seat management, and a rollout playbook.

Use it alongside your MCP server work. Claude Code settings such as `allowedMcpServers` and `deniedMcpServers` control which servers users can connect to, while the guide is the place for sign-in, provisioning, seats and planning the rollout.